Among the listings in the Claude Marketplace is one labeled "AI Search Platform" and marked as powered by Claude. The product is aimed at marketers, and its vendor says it helps them analyze brand performance and execute strategy across key channels. That listing belongs to the AirOps AI Marketing Platform, offered by the company AirOps.